**We're on a Claude Team plan. Can I restrict CVP to internal projects and carry on serving customers from the same organization?**

A Team plan doesn't allow that split. Cyber Verification Program (CVP) access on Team plans applies to the whole organization. It turns on automatically for every user once you're approved, and you can't limit it to internal work.

This has a direct consequence for customer work. Don't serve customers from an organization that has CVP access until Anthropic has approved that service or product for external use.

Claude Console works differently, because CVP there applies only to assigned workspaces, and customer traffic can stay in a workspace without it.